**Q: Claude API agent loop, Python. Stop reason is `end_turn`. How do I get the answer out?**

A `stop_reason` of `end_turn` means Claude is done, and the final answer is in `response.content`. Iterate over its blocks, take `block.text` from each block where `block.type == "text"`, and then break out of the loop:

```python
    if response.stop_reason == "end_turn":
        for block in response.content:
            if block.type == "text":
                print(block.text)
        break
```

This branch sits inside your `while True:` loop, right after the call to `client.messages.create`. The loop needs two other branches as well: one that runs tools on `tool_use`, and one that breaks on any other stop reason.